**Different sandbox wording on devices with a local configuration file**

A device that takes its Claude Desktop configuration from the local configuration file may word its SSH sandbox warnings differently. The messages in question are the ones for the reasons `cannot_start`, `unsupported` and `overridden`, shown when the sandbox on the remote host isn't confirmed. In place of calling it the organization's sandbox, they can describe the sandbox as `set in Setup`.